Writing a runbook for a fitness brand with regional Claude organizations, a developer lists two project-delete failures from Claude's Compliance API as separate mysteries. Both are 403 `permission_error` responses on projects in the new projects experience, and both have the same remedy.

The first has `error.details.error_code` set to `organization_requires_own_api_key`. The project's organization allows only a key created in that organization to delete this kind of project. Resend the request with a Compliance Access Key that covers only the project's organization.

The second carries no error code, and its message begins `Your API key can delete this kind of`. The key can delete only in its own organization, which does not hold the project. Resend with a key that covers only the project's organization. This second response can also arrive after an earlier call already deleted the project.